Months of careful project notes have left a backend developer who writes Go wondering whether her assistant's underlying knowledge has changed as a result. It has not. As Lydia Hallie's July 7, 2026 article on Claude Code explains, everything a Claude model "knows," such as TypeScript, popular frameworks or idiomatic Go, lives in its weights, the billions of numbers that turn input into predictions. Those weights are set during training and are read-only by the time anyone sends requests. Nothing in a prompt, a `CLAUDE.md` file or the context changes them. The term for this stage is inference, which means using the model after training is done, with the weights fixed. Her notes can steer a prediction when they are in context, but the weights stay as training left them.